**We've handled `pause_turn` for a long time by resending the paused response. After enabling Resumable Messages, continuations can come back as 400s. Does the procedure change?**

Yes. Resumable Messages is a beta feature of the Claude API, and it changes how you continue a paused turn. A `pause_turn` stop reason is what the API returns when it suspends the server-side loop that runs tools such as web search.

When the request has Resumable Messages enabled, you continue that paused response using its resumption token. A continuation that turns on Resumable Messages but carries no token can return a 400 error, which fits what you're seeing. Update the continuation code for those requests so that it passes the token along.